Webhook hardening in MCP Events (Beta, `io.modelcontextprotocol/events`) covers the delivery mode in which a server POSTs events to a callback URL registered by the client. It has four parts. Deliveries are signed with Standard Webhooks HMAC signatures. Callback URLs must use `https`. The server verifies an endpoint before it delivers anything there. The server also validates destination IP addresses in order to prevent SSRF (server-side request forgery).